**Thinking of picking Allow with no check so people stop complaining about refused big uploads. What am I giving up?**

Visibility into those files. File checks (beta, Claude Enterprise) normally send your AI security server a file frame, the request describing a covered claude.ai upload. For a file over your organization's size limit, Anthropic sends no frame, so your server never gets to rule on it.

By default Anthropic refuses such a file. Under **Allow with no check** it doesn't, and the file goes unchecked. The same gap opens in two other situations: in shadow mode and outside the rollout percentage, an oversized file also gets no frame and isn't refused.